**Claude Motion: how the animation is built**

Claude Motion is Anthropic's beta animation feature, announced October 8, 2026, and built for explaining a user's own work. Claude writes code that animates the user's text, charts, shapes, and images, which means any word, number, or timing can be changed. The feature does not use a video generation model, so its output contains no generated footage and no AI-generated people.